**Updating two pinned IDs: `claude-sonnet-5-5` and `claude-haiku-4-5-20251001`. What replaced them, and do the new ones carry the 30-day retention rule?**

Here is the mapping on the Claude API:

| Previous model | Current model | Suited to |
| --- | --- | --- |
| Claude Sonnet 5.5 (`claude-sonnet-5-5`) | Claude Sonnet 5.6 (`claude-sonnet-5-6`) | Tasks that need both speed and intelligence |
| Claude Haiku 4.5 (`claude-haiku-4-5-20251001`) | Claude Haiku 5.5 (`claude-haiku-5-5`) | Fast, cost-effective tasks |

None of these four models requires 30-day data retention; that requirement applies to Claude Opus 5.6 and Claude Fable 5.2. On the Haiku move, look for prefills (an `assistant` message last in `messages`): only Claude 4.5 and earlier models accept them, so Claude Haiku 5.5 returns a 400 error.